A night-shift responder loses hours to chores: sorting warnings, writing searches against the logs, and typing up notes on what happened. She asks which of these an AI tool could take on. William Lowe, CEO of the cloud security monitoring company Panther, listed the jobs in Anthropic's Panther case study. "Our AI agents triage alerts, write queries, summarize context, and add compliance-ready comments within the customer's own trusted environment," he said. Lowe claimed that this "leads to faster response times, less manual toil, and stronger security outcomes." Panther builds these agents on Claude in Amazon Bedrock, a pairing that Lowe said has "fundamentally changed the way we build and ship AI at Panther."